**`schema_enforcement_failed` in a Claude eval: error, fail, or partial credit?**

If your app doesn't recover from that stop, handle it the way an eval handles a refusal. It is a graded outcome rather than an error, and it gets a metric of its own, so it isn't summed with the zeros from ordinary wrong answers. Whatever partial output came back must never be scored as a pass, even if the fragment looks promising to your grader. The rule is conditional on recovery: it covers the `schema_enforcement_failed` stops that the app doesn't recover from.